**Q: I assumed cross-session memory for Claude Managed Agents meant stuffing my own notes into each new prompt. Is something built in, and does it work with a self-hosted sandbox?**

Memory stores are the built-in answer. A store gives agents persistent memory across sessions, and you attach it to a session as a `memory_store` resource. Stores support preconditions, versions and redaction. On a self-hosted sandbox, where tools execute in your own infrastructure, the SDK worker syncs a local copy of the store.

Mind the beta headers. Memory store endpoints use `agent-memory-2026-07-22`, which the SDK sets on `client.beta.memory_stores.*` calls. Sending `managed-agents-2026-04-01` as well on such a request returns a 400. Attaching a store is a session call and still uses `managed-agents-2026-04-01`.